Priya's spreadsheet-repair agent, built on the Claude API, seems to take many turns to fix one broken formula. She wonders whether a more capable Claude model, or letting the current one work harder, would finish the whole job sooner. She files the idea as a harmless settings change.

Both ideas are latency levers that cost money. Moving to a larger model or a higher effort level belongs in the same paid group as fast mode, pre-warming and hedged requests. Before measuring either, Priya should compare today's cost per task with what the move would add, using current documentation and pricing, and check the result against her cost limit. If she has set none, the default is no extra cost. Whether the job really finishes sooner has to be measured: time the current setup beside the change in one run, on the same tasks, from the same client.